**Q: What kinds of AI agents were organizations planning to build over the next year?**

The 2026 State of AI Agents Report asked respondents which option best described their organization's plans. The most common answer, at 39%, was developing agents for multi-step processes within single departments. Deploying agents for cross-functional projects drew 29% overall and 38% among enterprises. Another 16% planned agents for repetitive single-step tasks such as data entry or basic customer queries, and 13% planned autonomous agents for strategic initiatives requiring minimal human oversight. Only 3% said they did not plan to build or implement AI agents.